**Which agents a coordinator may spawn**

A Managed Agents agent on Amazon Bedrock can act as a coordinator that spawns other agents as session threads. Terraform users who want the roster of those permitted agents, each already resolved to a specific version, find it in a read-only list called `agents`. That list belongs to `coordinator`, the single nested attribute of `multiagent`, in the `anthropic_beta_bedrock_agent` data source of the public-beta Anthropic Terraform provider. The full path is:

```
multiagent.coordinator.agents
```